Mei is a contractor who switches between several clients' Salesforce projects. She is tired of starting each coding session by explaining to her assistant what kind of project she has open and which org it belongs to.

The Salesforce Development plugin for Claude Code handles that step. According to its Claude marketplace listing, when Claude Code is opened in a Salesforce DX project, the plugin auto-detects the environment and injects org context, meaning information about the Salesforce org. It then assists through three channels: validated skills, the Salesforce CLI (Salesforce's command-line tool) and Salesforce-hosted MCP servers. The condition is that Claude Code is opened in a Salesforce DX project. Mei authorizes her org with `sf org login web`, opens the client's project, and describes in natural language what she wants to build.